**Matching split IDs to result rows**

Some eval runners sanitize case ids to make them usable in file paths, then key their result rows on the sanitized version. A train/test assignment for a Claude-powered app's hill-climb therefore has to use the ids that the runner actually wrote. Copy them from `prompt_id` in the baseline output, `baseline/results.jsonl`, character for character. Settle the assignment a single time and leave it alone across all improvement rounds. The file that stores it is `_state.json`.